A monitoring page for a game studio's localization agents crashes on some rows, because it reads an ID and version for every worker and a few have neither. The rows are `SessionThread` objects from Claude Managed Agents (beta), one per thread, and their `agent` field has three shapes.

Normally it is a resolved snapshot of the agent config: `id`, `name`, `model`, `system`, `tools`, `skills`, `mcp_servers` and `version`. A thread for an advisor, which the agent consults mid-turn, carries only the two-field form `{"type": "advisor", "model": ...}`. Threads of agents that a workflow or the coordinator defines carry the `inline` form: the session agent's config without `id`, `version` or `multiagent`, and with its own `name`, `description` and `system`. The page should expect `id` and `version` only on the normal snapshot, label inline agents by `name`, and label advisors by `model`.